A high school history teacher named Devon has a short break between classes. He uses Claude.ai for lesson ideas, quiz questions and feedback drafts, and a colleague told him that there is a tidier way to work with Claude than the jumble of chats he has now. He wants a quick lesson that he can finish before the bell rings.

Claude Academy has a tutorial suited to this gap in his schedule. It is called "Intro to Projects", it covers Claude.ai, and it is listed at 7 minutes. The tutorial teaches how Projects, a feature of Claude.ai, can streamline a workflow with Claude so that conversations become more organized and efficient. Devon can open it at https://academy.claude.com/tutorials/intro-to-projects and fit it into a ten-minute break.